**`created_at` and `updated_at` in a Get RBAC Role response**

`created_at` and `updated_at` are the two timestamp fields in the example response of Get RBAC Role, the Claude API endpoint that retrieves a role-based access control (RBAC) Role by ID and is available to Claude Enterprise organizations only. Both are JSON strings rather than numbers, and both hold the same value in the example:

```json
{
  "created_at": "2024-10-30T23:58:27.427722Z",
  "updated_at": "2024-10-30T23:58:27.427722Z"
}
```